**Comparison: reading a Subbly store and changing it**

The Subbly Ecommerce Toolkit plugin in the Claude marketplace connects an AI assistant to a store on the Subbly ecommerce platform. Its components differ in whether they modify that store. Three of them, as the plugin describes them, show the difference.

| Component | Subject | Changes the store? |
|---|---|---|
| `subbly-store-insights` | Business questions answered from live data | No |
| `subbly-customers-and-orders` | Customers, orders and billing | Yes |
| `subbly-coupons` | Coupons and discount codes | Yes |

`subbly-store-insights` answers questions "without changing anything". The questions it covers include how many active subscribers a store has, new signups, cancellations and the reasons customers cancel, revenue and paid invoices.

`subbly-customers-and-orders` does both lookup and management. After finding a customer, it can edit that person's details, tags, consent, notes, saved addresses, pickup contacts and payment methods. Giving store credit and removing it are also in its description.

`subbly-coupons` is described by three actions: create, change and retire. The offers it handles are percent off, amount off, a first box that is free or discounted, free shipping and free gift products with an order, and it covers limits on who can use a code.

Suppose a store owner first asks why customers cancel. That question goes to `subbly-store-insights` and leaves the store as it was. If the owner then wants to give one customer store credit, the work moves to `subbly-customers-and-orders`, while retiring an old discount code is a job for `subbly-coupons`.